**The Mercury Plugin for Claude**

Mercury is one of the plugins listed in the Claude marketplace. It links a user's Mercury account to Claude so that the user can work with the account from the place where they are already working. The listing describes three purposes: understanding and analyzing finances, organizing and categorizing transactions, and setting up payments and transfers for approval in Mercury.

The company behind the account is described precisely in a footnote to the listing. Mercury is a fintech company and is not an FDIC-insured bank. Banking services come through two institutions, Choice Financial Group and Column N.A., both identified as Members FDIC.

A plugin does its work through tools, which are named operations that the developer makes available to Claude. The tools most closely matched to the first two purposes, analysis and organization, fall into two groups.

The account group has four members:

- `getAccounts`
- `getAccount`
- `getAccountStatements`
- `getCashflowSummary`

The transaction group has three:

- `listTransactions`
- `getTransactionById`
- `updateTransaction`

All four account tools begin with `get`. Among the transaction tools, one name begins with `list`, one with `get` and one with `update`, and `updateTransaction` is the only one of these seven whose name refers to changing a record. The third purpose, preparing payments and transfers, is served by a separate group of tools, and what those tools set up goes for approval in Mercury.